An operations lead at a shipping company has a repetitive process that his team handles by hand every morning. He asks the company's developer whether Anthropic offers building blocks for automating something so specific, since no ready-made product matches their workflow.

The developer points to the Claude Agent SDK. Anthropic's September 29, 2025 article "Building agents with the Claude Agent SDK" describes it as a collection of tools that helps developers build agents on top of Claude Code, Anthropic's agentic coding solution. According to Anthropic, "At its core, the SDK gives you the primitives to build agents for whatever workflow you're trying to automate." Primitives here means basic parts that a developer assembles, so the developer would build an agent for the morning process from those parts, with Claude Code as the foundation underneath.